**`verbose=True` on `MultiModalLLMCompletionProgram`**

`verbose=True` is one of the arguments given to `MultiModalLLMCompletionProgram.from_defaults` in the Claude Cookbook LlamaIndex multi-modal notebook (Python, published March 8, 2024), where an `AnthropicMultiModal` LLM reads stock information from an image. When the program created with this setting was called as `response = llm_program()`, it printed the model's raw JSON answer behind the prefix `> Raw output:`.

```
> Raw output: {
  "fund": "ARKK",
  "tickers": [
    {
      "direction": "Buy",
      "ticker": "TSLA",
      "company": "TESLA INC",
      "shares_traded": 93664,
      "percent_of_total_etf": 0.2453
    }
  ]
}
```